The contractor whose GitHub token a craft brewery used for its inventory app has moved on, and the brewery's developer now has a token of her own. An agent session that refactors the app's code still carries the old one, and she assumes she must delete the session and create another.

Claude Managed Agents lets her replace the token on the existing session. The mounted repository is a session resource, and the PHP SDK updates it with `$client->beta->sessions->resources->update`. The resource ID is the first, positional argument. The session ID and the new token are the named arguments `sessionID` and `authorizationToken`.

```php
$listed = $client->beta->sessions->resources->list($session->id);
$repoResourceId = $listed->data[0]->id; // first entry is the repository

$client->beta->sessions->resources->update(
    $repoResourceId,
    sessionID: $session->id,
    authorizationToken: 'ghp_your_new_github_token',
);
```

Index 0 is right only when the repository is listed first.